**Between two requests my worker produced a progress line and then the final outcome. What `status` do I send, and in how many blocks?**

Send one block with the `status` of the newest output. With async tools on the Messages API, a `user` message can carry only one result for each call, so several late outputs (output sent after the first `status: "running"` answer) are joined into a single `tool_result`. For text, put a line break between them:

```json
{
  "type": "tool_result",
  "tool_use_id": "toolu_01",
  "content": "Job 12: 120 of 228 tests done so far.\nJob 12 has finished.",
  "status": "completed"
}
```

If the newest output were still a progress update, the joined block would have `status: "running"`. Joining applies to late outputs only: never join one to the call's first running result.